A validation script for a drone-survey tool holds three hand-typed model allowlists, one per hosting platform, and they keep drifting apart. The tool's agent answers surveyors while photo stitching runs, and its developer wants a simpler rule.

The agent relies on async tools in Claude Managed Agents (beta), which let it respond while tool calls are in progress. For this feature, the platforms' model lists differ only in the Mythos family. Claude Mythos 5.2, Claude Mythos 5.1, and Claude Mythos 5 are listed for the Claude API and for Claude Models on Google Cloud (Anthropic managed). They are not listed for Claude Platform on AWS.

One shared list of 11 models therefore covers all three platforms: Fable 5.2, 5.1, 5; Opus 5.6, 5.5, 5, 4.8; Sonnet 5.6, 5.5, 5; and Haiku 5.5. The script adds the three Mythos models everywhere except AWS.